**Q: How do I switch on beta features in the TypeScript Agent SDK, and which ones can I pick from?**

Use the `betas` option. The available beta features are listed by the `SdkBeta` type, which contains a single value:

```typescript
type SdkBeta = "context-1m-2025-08-07";
```

If what you want is a session with a 1M-token context window, the setting to change is the `model` option. Set it to a model that has that window by default, such as `claude-opus-5-5`, whose sessions compact near 400K tokens by default. Alternatively, set it to the `[1m]` variant of a model that has one, such as `claude-opus-4-6[1m]`.